**I assumed the MCP tunnels `setup init` command defaults to the right Claude API address. Can I leave the URL out?**

No, that value has no default. For MCP tunnels on Claude Platform (research preview), `setup init`, the command that attaches to or creates a tunnel and registers its CA, requires the Claude API base URL. You have two ways to supply it: the `--api-url` flag or the `API_URL` environment variable.

With Docker Compose, the flag form looks like this, where `<base-url>` stands for the Claude API base URL and `dir:/path` stands for your output directory:

```bash
docker compose run --rm setup init --api-url=<base-url> --output=dir:/path
```

If `API_URL` is set in the environment that the `setup` binary runs in, the flag can be omitted.